**What happens when `askUserQuestionTimeout` expires**

`askUserQuestionTimeout` sets how long (`60s`, `5m`, or `10m`) a multiple-choice question from Claude Code's `AskUserQuestion` tool may sit with no input. Once that period runs out, the dialog closes on its own. Claude Code submits any options you had already selected and tells Claude that you may be away from your keyboard. Claude then proceeds on its own judgment, and it can ask the question again later. Questions asked in a background session, in screen reader mode, or during a Remote Control connection never expire this way.